**Secondary sidebar support in the Claude Code VSCode extension**

Secondary sidebar support was added to the Claude Code VSCode extension in version 2.0.56. It applies to VS Code 1.97+ and allows Claude Code to be displayed in the right sidebar while the file explorer stays on the left. Using it requires setting sidebar as Preferred Location in the config. Version 2.0.56 also added a setting to enable or disable the terminal progress bar (OSC 9;4).